**Q: Linux machines: does the Claude Desktop move from a cloud provider to Claude Enterprise work there, and where do the keys go?**

It works with the same steps as on other platforms, though Claude Desktop on Linux is in beta. Write the configuration keys as JSON in this root-owned file:

```
/etc/claude-desktop/managed-settings.json
```

Get the file's ownership and permissions right. If it doesn't meet the ownership and permission rules, Claude ignores every key in the file.

Each Linux computer also needs an unlocked desktop keyring, such as GNOME Keyring or KDE Wallet, so that Claude can protect what it saves.